**Plain-English versions of "no IP indemnity" and "subprocessor list not disclosed"?**

The stakeholder-summary skill, which ships in the commercial-legal plugin of Anthropic's claude-for-legal repository, has both in its table of legal findings and business translations.

"No IP indemnity" is rendered as: "If someone sues us claiming this tool infringes their patent, the vendor isn't on the hook to defend us." The vendor has no obligation to step in for the customer in that kind of suit.

"Subprocessor list not disclosed" becomes: "We don't know what other companies will have access to our data through them." The gap is that the customer can't see which outside companies reach its data by way of the vendor.